**No mods load in a newly opened directory in Claude Code**

Suppose none of your Claude Code mods load in a directory you've opened for the first time, so their commands, drawings and behavior changes are all missing. The cause is a question about that directory that you haven't answered yet. Run `claude` from the directory to start an interactive session, then accept what it shows at the start: the trust prompt.